**Q: I came across something called "Collaborative Apps" in the Zoom plugin for Claude. What kind of app is that about?**

It is a use-case guide inside the Zoom plugin, which lives in the partner-built folder of Anthropic's knowledge-work-plugins repository on GitHub. The guide covers Zoom Apps in which several meeting participants work with the same shared state at the same moment. Its own shorthand is "like Google Docs for Zoom meetings". The examples it gives are shared whiteboards, polls, text editors and dashboards. The defining feature in each case is that the state is shared across participants in real time, so it is not private to one person's copy of the app.